**Q: Our identity provider controls everyone's access level in Claude. How do we get Claude Tag channel managers working?**

Do it through group mapping. Channel managers, an Enterprise plan role for setting up Claude in specific Slack channels, need the **Custom roles** access level for their role to work. When your identity provider manages access levels, you can't change a level on the Members page, and adding someone as a channel manager doesn't move them to **Custom roles** the way it otherwise would for User or Claude Code user members.

Instead, put the channel managers in an identity provider group and map that group to the **Custom roles** level. You still name them as managers through **Add managers** on the channel's page.